A file frame is the request that an Inference hooks file check (beta, Claude Enterprise) sends to an organization's AI security server about a file uploaded on claude.ai. It holds the file's metadata and its sensitivity labels. It also identifies the member by ID, email address and group names, each when available. Finally, the frame names the app that the member used and includes the conversation ID if the app sends one.